**Claude in Production: Executive Briefings: Audience, Questions and Speakers**

"Claude in Production: Executive Briefings" is a webinar series from Anthropic. It consists of live briefings for technology and security leaders, and its subject is what it takes to run Claude safely at enterprise scale. Anthropic describes the intended audience as executives and the leaders who work alongside them.

The series is organized around questions. An organization that puts AI models and agents into production faces a number of them, and each briefing takes on one. Anthropic names these:

1. How to run the rollout with visibility into how Claude is used.
2. How to think about cybersecurity in the new era of LLM models.
3. How safeguards work.
4. How to evaluate the newest Claude models.

Speakers come from inside and outside the company. From inside, Anthropic brings its security and product leaders and its researchers. From outside come guests from customers and partners. Anthropic characterizes the speakers as "the people who do the work."

The topics reflect the two kinds of leader that the series addresses. Cybersecurity and safeguards are among the named questions in a series meant partly for security leaders, while rollout and model evaluation appear in a series also meant for technology leaders.